**Q: If I drop from `EnvironmentWorker` down to the session tool runner in Managed Agents, do I lose control over parallel tool calls?**

You keep it. The session tool runner, `client.beta.sessions.events.tool_runner()` in Python (TypeScript: `client.beta.sessions.events.toolRunner()`; Go: `client.Beta.Sessions.Events.NewToolRunner()`), runs tool calls for a single session in the Managed Agents beta. It accepts the same `max_concurrent_calls` option (TypeScript: `maxConcurrentCalls`; Go: `MaxConcurrentCalls`) as `EnvironmentWorker`, where the default is 1 and higher values require tools that are safe to call concurrently.

What changes is tool setup. The runner takes its tool list as `tools` (Go: `Tools`), and building that list is your job: set up an `AgentToolContext`, the execution context for tool calls, and pass it to `beta_agent_toolset_20260401(env)` (TypeScript: `betaAgentToolset20260401(ctx)`; Go: `agenttoolset.BetaAgentToolset20260401(env)`).